A QA tester starts her first benchmark run and watches a blank terminal. She opens the results file, finds it empty, and reaches for the keys to kill the process.

With tau2, the command-line tool of Sierra's tau2-bench, both signs are normal, according to the τ-bench setup guide for Anthropic's Picking the Right Model workshop. tau2 creates `results.json` up front with `"simulations": []` and writes entries only when the whole run finishes, so tailing the file shows no progress. For a backgrounded run, the guide says to wait for the process to exit before inspecting results, for example:

```bash
until ! pgrep -f "tau2 run" > /dev/null; do sleep 3; done
```

Stdout is also heavily buffered. Even in the foreground, a 1-task smoke test prints nothing for 1-2 minutes before the metrics panel appears, and that silence does not mean the process is hung.